A lawyer at a small firm writes no code, but her days involve documents on her computer and several different tools. She has heard of three ways to use Claude and cannot tell which one is meant for her kind of job.

The Claude product matrix, a "when to use what" table in Anthropic's Claude Cowork product guide, compares Chat, Claude Code and Claude Cowork. It says Claude Cowork is best for cross-app knowledge work that touches files and multiple tools, which describes her situation. Its primary users are knowledge workers, and the matrix names analysts, PMs, operators, researchers, marketers and lawyers. The matrix lists the Claude desktop app as where Claude Cowork runs, so that is the app she would open.